Nothing at all and everything at once can both come from the same mistake in a filtered request. The beta Usage and Cost Analytics API on Claude Platform returns all usage when the filter holds an empty entry, and no rows when it holds a value, if the filter names a project tag key that the organization never created. Tag names are listed on the tags page in claude.ai at `https://claude.ai/admin-settings/tags`, where the key can be checked.